**Conditions for CA reuse, by MCP tunnel certificate option**

CA reuse on a Claude Enterprise MCP tunnel means skipping the steps that create a certificate authority and add it to the tunnel. Under "Your own CA", reuse one made for that option if it's active on the tunnel and setup hasn't refused it, as when several clusters share it. Use its `ca.crt` and `ca.key`. Under "Your own server certificate", reuse one made for that option if it's active on the tunnel, and use its `ca.crt`, because a new CA takes one of the tunnel's two places.